After adding a local recipe-database helper to Claude Desktop, Tomás, who manages a catering kitchen, asked it about Friday's menu and got nothing useful back. He could not tell whether the helper had been picked up at all, so he kept retyping the question in different words.

Rewording will not tell him that. His helper is a Model Context Protocol (MCP) server, a program that Claude Desktop connects to as a client, and Claude Desktop has a place for checking the status of such a server. Tomás clicks the plus icon in the chat input. He then looks for his server under **Connectors** or **Plugins**. Because the server is listed under one of those two headings, he should check both before drawing a conclusion. If something still seems wrong, Claude Desktop's log files record server connection events and configuration issues, and they are a sensible place to look next.